After `certificates.caSecret` names your new certificate authority (CA), a Claude Enterprise MCP tunnel on Kubernetes still needs setup to run before it has a server certificate from that CA. Be ready first: the certificate goes into service in this step, with no undo through `helm rollback`. On Argo CD, set `setup.skip: false` for a single full sync and restore `true` afterward. On Helm, upgrade at the recorded chart version and digest with `setup.force=true`:

```bash
helm upgrade mcp-tunnel \
  oci://us-docker.pkg.dev/anthropic-public-registry/charts/tunnel:<chart-version>@<chart-digest> \
  -n mcp-tunnel \
  -f values.yaml \
  --set setup.force=true
```